A developer whose agent operates point-of-sale software upgrades by editing one string. He changes the tool's type to the new version and leaves the screen size settings in place, and the entry is rejected.

His old entry for Claude's computer use tool looked like this:

```json
{
  "type": "computer_20251124",
  "name": "computer",
  "display_width_px": 1024,
  "display_height_px": 768,
  "display_number": 1
}
```

The `computer_toolset_20260801` toolset rejects `name`, `display_width_px`, `display_height_px`, `display_number` and `enable_zoom`. Migrating the `tools` entry means setting the new `type` and deleting all five fields wherever they appear. With default settings, which leave zoom enabled, the result is short:

```json
{"type": "computer_toolset_20260801"}
```

The toolset takes no display dimensions. Claude returns coordinates in the pixel space of the full-display screenshots it receives, so the application handles resizing and coordinate scaling in its own code.